A bike-share operator has a function named `update_unit`, and renaming it would break older clients. The developer worries that Claude, looking functions up on demand, will never connect that name to a request about an e-bike's battery.

With the tool search tool on Claude Platform, the name is only one of four things searched. The catalog also covers each tool's description, its argument names and its argument descriptions. Here the word "battery" appears in both the description and an argument name:

```json
{
  "name": "update_unit",
  "description": "Record the battery charge of an e-bike",
  "input_schema": {
    "type": "object",
    "properties": {
      "unit_id": {"type": "string"},
      "battery_level": {"type": "string"}
    },
    "required": ["unit_id"]
  },
  "defer_loading": true
}
```

The definition sits in the `tools` array next to a search entry, `tool_search_tool_regex_20251119` or `tool_search_tool_bm25_20251119`, on a Claude 4.5 or later model such as `claude-haiku-5-5`. The function can keep its name.